A report on speeding up a Claude API workload may state that its closing numbers came from a fresh pass over the same tasks used during the search. That happens when dividing the eval would leave either set with too few tasks for the chosen percentile. Only if both sets keep enough tasks are some held out for the end. A measured latency search settles this choice, on tasks set aside for the final re-run, alongside its decision rules.